A vineyard cooperative wants an assistant that crunches harvest spreadsheets by running code in its own workspace. The developer has started a helper function that stamps an opt-in header onto every outgoing request, because she heard the hosted agent service isn't generally available yet.

She heard correctly: Claude Managed Agents, which provisions a container per session where an agent's tools execute, is in beta, and its requests need a beta header. Most of her helper is unnecessary, though. The Anthropic SDK sets the required header by itself on the Managed Agents namespaces, such as `client.beta.agents` and `client.beta.sessions`, and on `client.beta.memory_stores`.

One call needs manual handling. Listing a session's files by filtering `files.list` on `scope_id` requires `managed-agents-2026-04-01`, and `client.beta.files` does not add it. In the TypeScript SDK:

```typescript
client.beta.files.list({scope_id: session.id, betas: ["managed-agents-2026-04-01"]})
```